**Q: Our Claude stream on Amazon Bedrock ended in an error with no explanation, partway through a JSON output. Could the schema be involved?**

It could. On models later than Claude 5.5, the Claude API normally reports a structured outputs mismatch as a 200 response with the stop reason `schema_enforcement_failed`. Amazon Bedrock turns the same failure into an error. A stream ends with an error, and that error might not give the reason, so you can't always confirm the cause from it.

Non-streaming requests on Bedrock are easier to diagnose. They return a 400 error, and for JSON outputs it says "the response could not be completed to match the schema." Put your Bedrock handling for this failure in the error path.